**The numbers 60, 200 and 20 in Claude Desktop's saved-session list**

Sixty is the most session files that Claude Desktop 7.37095.0 or later checks in a folder, working from the newest and passing over sessions it already has for that host. Two hundred is how many of the newest files can send their names, sizes, and times to the device, with more when the folder's host path is over 200 characters long; each worktree adds up to 20. A run of `claude auth status`, which opens no session, comes first. These limits govern the `/resume` list on Linux or macOS SSH hosts with Amazon Bedrock.